**How to control when Claude Tag speaks in a Slack channel**

Claude Tag lets a team add Claude to a Slack channel. Claude works alongside the team there and responds in two circumstances: when it is @-mentioned, and proactively when it thinks it can help. The steps below reflect Anthropic's description as of August 13, 2026.

**To restrict it in plain language,** give an instruction such as "Never respond here unless someone tags you."

**To invite it into a topic,** write something like "Feel free to jump in on anything about the deploy pipeline."

**To limit it to tagged messages with a setting,** switch "Respond automatically" off. Any member can do this, and Claude then speaks in that channel only when someone tags it.

**To get its attention in a channel where it has gone quiet,** @-mention it. Claude Tag keeps a close watch on a few channels and gives the others less attention until it is tagged in. If it keeps finding, one message after another, that it has nothing to contribute to a channel, it goes to sleep there, and an @-mention wakes it instantly.

**To know that it heard you,** watch for the acknowledgement. Since the August 13, 2026 update, Claude Tag acknowledges you in seconds, where it previously operated silently while starting up. Anthropic noted that the task itself takes as long as before; only the silent first minute is gone.